**From scattered text blocks to named, cited values in Claude output**

Four blocks reading `grass_color: `, `green`, `\nsky_color: ` and `blue` make up two fields in a Claude API response with citations. Code appends the blocks in order, opens a new line at every newline, and gives each line the `citations` of any block that contributed text, whether that block held just a value or the full line. Colon-free lines are discarded. The others are divided at the first colon, with spaces trimmed from name and value. Names that were never requested, such as a closing note, are ignored. These steps parse the "field: value" format.